Baseline Descriptive Statistics, Section 9.4.5 of the FDA clinical protocol template in Anthropic's anthropics/healthcare clinical-trial-protocol skill, says intervention groups should be compared on baseline characteristics, including demographics and laboratory measurements, using descriptive statistics. The protocol should discuss the planned baseline statistics and indicate whether inferential statistics will be used. Content goes in if applicable; otherwise Section 9.4.5 is noted as not-applicable.